**Q: My logs show tool calls from Claude that all have the same name, `str_replace_based_edit_tool`, even when it's only reading a file. How am I supposed to tell the calls apart?**

Look inside `input`. The text editor tool on the Claude API is a single tool, so every `tool_use` block it produces carries `"name": "str_replace_based_edit_tool"`. The `command` field in the `input` object identifies the operation, and it takes one of four values: `view`, `str_replace`, `create` or `insert`. Next to it sit `path` and whichever parameters belong to that command. A read looks like this:

```json
{
  "type": "tool_use",
  "id": "toolu_01A09q90qw90lq917835lq9",
  "name": "str_replace_based_edit_tool",
  "input": {
    "command": "view",
    "path": "primes.py"
  }
}
```

Route on `input.command`. `view` reads a file or lists a directory, and the other three commands modify or create files.